**Ways to support below-level analysis in a social studies lesson**

A student who needs a way in can begin with a photograph, map or political cartoon before moving to text-based sources, or read a less complex text on the same topic with the same essential question and questions as other tiers. Writing can be supported with "This source shows ___ because ___. This matters because ___." A graphic organizer can be matched to the type of thinking. Fewer sources are allowed with a transfer step: "Analyze this one source first, then apply the same thinking to the second source." Anthropic's `k12-lesson-differentiation` skill accepts each of these in its social studies reference.